Two kinds of organization cannot validate a zipped plugin marketplace through `POST /v1/organizations/plugin_marketplaces/validate_archive`: Claude Platform organizations (those using the Claude Console) and organizations with HIPAA readiness enabled. Access requires a Claude Enterprise organization that does not have HIPAA readiness turned on. The rule is not special to this one endpoint, Validate Plugin Marketplace Archive; it applies to the whole Plugins API.